A project lead at a biotech startup is about to add a prediction plugin to Claude and asks whether it will also tell him if a compound reaches the brain. For the Inductive Bio plugin in the Claude marketplace, the answer depends on which models he means. The Inductive Bio MCP server gives users access to models for two physicochemical properties: LogD (lipophilicity) and pKa (acid/base ionization). Brain penetration belongs to Inductive Bio's full suite of ADMET models, where ADMET means absorption, distribution, metabolism, excretion, and toxicity. To access the full suite, the listing directs users to reach out to Inductive Bio at https://www.inductive.bio/book-a-demo. He can use the plugin for LogD and pKa predictions and contact the company at that address about the wider set of models.